**`anthropic_federation_rule` (Terraform data source)**

`anthropic_federation_rule` is a data source in the Anthropic Terraform provider. It reads a federation rule, which is an authorization rule binding an external OIDC (OpenID Connect) identity to Anthropic. The provider is in public beta, so breaking changes may require configuration updates, and its only official source address is `anthropics/anthropic`.

```hcl
data "anthropic_federation_rule" "example" {
  federation_rule_id = var.rule_id
}
```

Here `var.rule_id` stands for the ID of the rule being read.